The setup token, one of three certificate options for MCP tunnels in Claude Enterprise, does not allow several clusters to share one certificate authority (CA). With this option, the setup component of the tunnel stack (the software you deploy for the tunnel) creates and adds the CA. A design that calls for a common CA across clusters therefore uses your own certificates instead: you create the CA, and an Owner or Primary Owner adds it in claude.ai.